**My understanding is that the OneSignal plugin's credentials skill can't do all the console work itself, and that it guides me and uploads what it can. Right?**

Yes, that matches how it works. The credentials skill in the OneSignal plugin for Claude Code walks you through the console steps for five areas: Apple APNs keys, Firebase Cloud Messaging, web push, email DNS records and SMS senders. Once you have been through those steps, it uploads the keys it can on your behalf. The work is therefore shared, with you following the guided console steps and the skill handling the uploads that are open to it. Credentials is the second of the plugin's three skills, running after setup and before verify.